# Troubleshooting: a device left its MDM-delivered Claude Desktop on 3P configuration

**Situation.** Claude Desktop on third-party (3P) was configured through mobile device management (MDM), for example Jamf, Intune, Workspace ONE, or Group Policy. One user's app is now running as standard Claude Desktop or under another organization's configuration.

**Cause.** The user did not edit the settings, since end users can't change a configuration that MDM delivers. They can, however, move away from it in two ways.

- Signing in to claude.ai switches the app to standard Claude Desktop.
- On Claude Desktop 2.37337.0 or later, signing in to any organization that uses the admin console lets the user move the device to that organization's configuration.

**What the first change affects.** The two modes are built differently. Standard Claude Desktop loads its web application from claude.ai, sends inference to the Anthropic API, identifies the user by an Anthropic account, stores conversations on Anthropic's backend, and is configured in the admin console at claude.ai. In 3P mode, the web application is bundled inside the desktop app and inference goes to the configured provider. Identity is a random device identifier, plus an account where the deployment uses one. Conversations stay on the machine's local disk, and on the remote host for SSH remote sessions.

**Fix.** Restrict the device to Claude Desktop on 3P in the MDM profile. This one restriction prevents both changes.

**Related choices.** MDM is one of three central delivery models for 3P mode, alongside a bootstrap server and the Enterprise Admin Console. OS-native configuration can also be set per user. If the inference provider is the Claude API, use MDM or a bootstrap server.